**Q: My agent on the Claude API often replies with a tool call and no text. What do I time to capture "something usable showed up"?**

Use time to first visible output. It measures how long passes before the first output that a person or the application can use arrives from Claude. Two things qualify: the first text, or the start of a tool call. For your agent, the clock therefore stops when the tool call begins, even though no prose came back. In a chat interface, it usually stops at the first text the reader sees.

Thinking doesn't count as visible output under this measure. That separates it from time to first token, which stops at the first token of any kind, thinking included.